**Typefully: one connection for a whole workspace**

Typefully's listing on Claude's marketplace describes setup as a single step: "Connect once and Claude can manage every social media account in your Typefully workspace." Typefully is a social media scheduler for X (Twitter), LinkedIn, Substack, Threads, Bluesky, and Mastodon. According to the listing, the one connection extends to all of the accounts that the user's workspace contains.